**A request that ends with Claude's own response**

Most requests in a tool loop end with a `user` message, but one case on the Claude Messages API differs. A response stops while a server tool call or MCP connector call, shown as a `server_tool_use` or `mcp_tool_use` block, still has no result. The application returns that response as the last entry in `messages`, adds nothing behind it, and sends the request so the API can run the call. An async tools loop also saves its late results for a response that isn't paused. The signal for this handling is `stop_reason` `pause_turn`.